How a developer wants Zoom events delivered determines which skill Claude picks in the Zoom plugin from Anthropic's knowledge-work-plugins repository. One need is receiving event callbacks via HTTP, which the plugin's Query Routing Playbook ties to "Event lifecycle notifications". Another is a lower-latency event stream, tied to "Persistent real-time event transport". Requests for HTTP callbacks are routed to the `zoom-webhooks` skill, and requests for the lower-latency stream are routed to `zoom-websockets`.